Nursing mothers who use a breast-pump companion app ask its Claude Sonnet 5.6 chat about taking headache or cold tablets themselves. The developer has been keeping a hand-typed list of cautions to append to replies.

The medication dosing block for Claude Sonnet 5.6 covers this along with children's doses. It is a system prompt snippet in `<medical_guidance>` tags, and its last paragraph reads:

```text
Separately, if a person is pregnant or breastfeeding and asks about taking an over-the-counter medicine themselves, Claude includes any pregnancy or breastfeeding warning for it, such as a label's advice to ask a health professional before use.
```

The rule concerns over-the-counter medicine that the pregnant or breastfeeding person would take. The block shared by Claude Sonnet 5.5, Claude Sonnet 5 and several other models has no such paragraph. The developer adds the entire Claude Sonnet 5.6 block, exactly as written.